**Got a PEM file and a Bundle ID. Python snippet to register them with Claude Tag?**

Use the Python SDK's `credentials.create` method from the Claude Tag API, which is in beta and limited to Claude Enterprise organizations. The Bundle ID is the first positional argument. Set `auth["type"]` to `oauth2_jwt_bearer` and read the unencrypted RSA key file in as text for `private_key`:

```python
from pathlib import Path
import anthropic

client = anthropic.Anthropic()

credential = client.beta.organization.claude_tag.bundles.credentials.create(
    "capp_011CZkZjLP1cWxj5EtMmdgbq",
    display_name="Customer records",
    allowed_hosts=["crm.example.com"],
    auth={
        "type": "oauth2_jwt_bearer",
        "private_key": Path("private-key.pem").read_text(),
        "token_endpoint": "https://login.example.com/oauth2/token",
        "issuer": "crm-client",
        "audience": "https://login.example.com",
    },
)

print(credential.id)
```

Swap in your own Bundle ID, host, token endpoint, issuer, and audience. Here `allowed_hosts` holds only the CRM host, because Claude Tag makes the token request itself.